Samuel is designing an admin screen for a property-management tool. One panel should describe the credential store that the company's agents use, and he needs to know which details he can lay out on it.

The Claude API's beta Retrieve a Vault endpoint, `GET /v1/vaults/{vault_id}`, supplies those details. A vault stores credentials for Claude Managed Agents to use during sessions. Anthropic's example 200 response has seven fields:

```json
{
  "id": "vlt_011CZkZDLs7fYzm1hXNPeRjv",
  "archived_at": null,
  "created_at": "2026-03-15T10:00:00Z",
  "display_name": "Example vault",
  "metadata": {
    "environment": "production"
  },
  "type": "vault",
  "updated_at": "2026-03-15T10:00:00Z"
}
```

No credential values appear in this example. Samuel can plan his panel around `id`, `display_name`, `metadata`, `type`, `archived_at`, `created_at` and `updated_at`.